Time in a Claude API agent can be lost in the loop around the model calls: a turn stalls while context is being compacted, one agent carries work that is independent and could be delegated, or the agent makes more round trips than the task needs. The remedies are to compact in the background, pass independent work to subagents, and reduce the number of round trips. Together they form the lever that the Claude Cookbook's latency optimization notebook names agent loop efficiency.